# Comparing `App` methods by direction of travel

In an MCP app, a widget is an interactive component rendered in an iframe inside the chat. According to the `build-mcp-app` skill from the `mcp-server-dev` plugin, the widget's script reaches the host through the `App` class in `@modelcontextprotocol/ext-apps`. The connection is persistent and bidirectional: new tool results arrive and user actions go out for as long as the conversation remains active. Several of the class's members, grouped by the direction they work in, are compared here, with `app` as the instance.

| Direction | Member | Purpose |
|---|---|---|
| Host to widget | `app.ontoolresult = fn` | Delivers the tool's return value |
| Host to widget | `app.ontoolinput = fn` | Delivers the input arguments that Claude passed to the tool |
| Host to widget | `app.getHostContext()`, `app.onhostcontextchanged` | Supply the theme, host CSS variables, `containerDimensions`, `displayMode` and `deviceCapabilities` |
| Widget to host | `app.requestDisplayMode({mode})` | Asks for `inline`, `pip` or `fullscreen` |
| Widget to host | `app.downloadFile({name, mimeType, content})` | Starts a host-mediated download, with `content` in base64 |
| Widget to server | `app.callServerTool({name, arguments})` | Calls another tool on the widget's own MCP server |

`ontoolinput` and `ontoolresult` cover the two ends of a tool call, the arguments going in and the value coming out. Display mode appears in both directions: the host reports `displayMode` as part of its context, while the widget asks for a mode through `requestDisplayMode`.

`callServerTool` is the entry in this table whose target is the server rather than the host. The widget's Content Security Policy prevents network calls to arbitrary origins, so such calls should be routed through it.

One setting has no direction, since it is a constructor option. Creating the object as `new App(info, caps, {autoResize: true})` makes the iframe's height track the rendered content.